**How long is the first lesson of the pK-12 trainer course, and what's in it?**

Plan on about 5 minutes. The introductory lesson of AI Fluency for pK-12 Train the Trainer on Claude Academy is short and sets you up to facilitate. It covers three things: how the kit connects to the main course, AI Fluency for pK-12 Educators; why educator voice belongs at the center of AI decisions; and what is in the kit and how to use it to run your own session. The lesson that follows, Train the trainer kit, lays out the workshop deck, the facilitator guide, and the learner workbook.